A desktop bug-reporting tool captures a PNG screenshot and needs a written description of it. The picture exists only on the machine running the tool, with no web address, and it is used once.

A base64 image source in the Claude Messages API fits, because the encoded picture rides inside the request body. The block names the format in `media_type` and carries the encoded string in `data`. A text block with the instruction follows it. This Python SDK call uses `claude-opus-5-6` and a sample string in place of the screenshot:

```python
image1_data = "iVBORw0KGgoAAAANSUhEUgAAAAEAAAABCAIAAACQd1PeAAAADElEQVR4nGP4z8AAAAMBAQDJ/pLvAAAAAElFTkSuQmCC"

client = anthropic.Anthropic()
message = client.messages.create(
    model="claude-opus-5-6",
    max_tokens=1024,
    messages=[
        {
            "role": "user",
            "content": [
                {
                    "type": "image",
                    "source": {
                        "type": "base64",
                        "media_type": "image/png",
                        "data": image1_data,
                    },
                },
                {"type": "text", "text": "Describe this image."},
            ],
        }
    ],
)
print(message)
```

In the real tool, `image1_data` holds the encoded screenshot.